Explaining her shop from scratch every time she asks for help is what a florist wants to avoid. After finishing setup, she asks where her answers go and whether other tasks will pick them up.

For Anthropic's Small Business plugin, the pass criteria of the smb-onboard skill specify the location. The business context, meaning the profile gathered during onboarding, must be written in the Cowork session memory directory under this heading:

```
## Business context
```

The profile holds details such as what the business does, its size, its top headaches and its connected tools, and the owner sees a draft first. In the skill's example transcript, once a made-up owner approves the draft, Claude says: "Saved. Every skill from here will know your business." The plugin's README lists 44 skills spanning finance, sales, marketing, operations and hiring.